**Scope and structure of "Model Context Protocol: Advanced topics"**

The Claude Academy course "Model Context Protocol: Advanced topics" deals with the technical implementation of Model Context Protocol (MCP) servers and clients. Its range runs from basic message passing to production deployment strategies. The material is organized in three parts: "Core MCP features", "Transports and communication", and "Assessment and next steps".